**InputJsonEvent**

`InputJsonEvent` is the streaming event type that carries tool arguments in a Claude API response. It appears when streaming is enabled and Claude uses a tool, and each event delivers a piece of the JSON arguments that Claude is generating. It differs from `ContentBlockDelta`, the event used for regular text generation. A streaming pipeline written only for text needs handling added for `InputJsonEvent` once tools are part of the request.